Release night at a mobile banking startup drags on because the agent that works with the team's GitHub repositories stops for confirmation at every step. The team operates the GitHub tool server itself and trusts it.

Claude Managed Agents (beta) defaults MCP toolsets, the tools of a connected MCP server, to the `always_ask` permission policy in the API. Setting `always_allow` on the `mcp_toolset` entry lets those tools run without confirmation. In Python:

```python
agent = client.beta.agents.create(
    name="Dev Assistant",
    model="claude-opus-5-6",
    mcp_servers=[
        {"type": "url", "name": "github", "url": "https://mcp.example.com/github"},
    ],
    tools=[
        {"type": "agent_toolset_20260401"},
        {
            "type": "mcp_toolset",
            "mcp_server_name": "github",
            "default_config": {
                "permission_policy": {"type": "always_allow"},
            },
        },
    ],
)
```

Use this setting only for an MCP server you trust. It also covers tools the server adds later.